Lucía runs Claude Code with `-p` in a nightly job behind a gateway that doesn't forward what the server's checks need. She figures that asking for a plan first will sidestep any interruptions from February 16, 2027, onward.

Plan mode doesn't get around them. In Claude Code sessions without the server's auto mode checks (the classifier review of actions before they run), plan mode shows the same approval prompts or denials when it uses auto mode's checks.

How to avoid them depends on how Claude Code runs. At an interactive prompt, Lucía can switch permission modes with `Shift+Tab`. For `-p` runs like her nightly job, and for Agent SDK runs, she can use `dontAsk` mode with allow rules.